A newsroom trainer named Hye-jin works with reporters who already use AI assistants comfortably. A survey of every skill would repeat what they know, and they have asked her to go much further on one thing.

The focused approach to teaching the AI Fluency Framework suits this request. As presented in Claude Academy's course on teaching AI Fluency, it is a deep dive into a single competency rather than a tour of all four (Delegation, Description, Discernment and Diligence). Its benefit for more experienced students is greater depth. Hye-jin would choose one competency, for instance Discernment, and build the whole workshop around it. Before committing, she should check the choice against the reporters' readiness, the time available and the learning goals. If new hires with no AI experience joined, the step-by-step linear approach would work best for them.